**Q: Claude Sonnet 5 accepted my sampling parameter when it was left at the default value. After I switched the `anthropic-version` header to `2026-10-21`, the same request is rejected. Why?**

The API version tightens the rule. Claude Sonnet 5 rejects non-default sampling parameters in general, and on API version `2026-10-21` it rejects any value, the default included. Remove the parameter from the request entirely.

Use `effort` for tuning instead: Claude Sonnet 5 supports `low`, `medium`, `high`, `xhigh` and `max`. Adaptive thinking is on by default, so omitting `thinking` runs adaptive. Manual `budget_tokens` has been removed on this model, so delete that too if older code still sends it.